**`scroll_amount`**

`scroll_amount` is an optional field of the `scroll` action's input in the browser toolset of the Claude platform's beta Messages API. Its unit is the scroll-wheel notch. The minimum is 1, the maximum is 10, and the default is 3. The example below asks for the largest allowed scroll:

```json
{
  "scroll_direction": "down",
  "target": {"type": "coordinate", "x": 300, "y": 300},
  "scroll_amount": 10
}
```